**Whose access Claude Tag uses for Enterprise Server repositories in a DM**

*Q: Our admin granted a GitHub Enterprise Server repo in a bundle. That means Claude can use it when I message it privately too, right?*

Bundle grants aren't what Claude uses there. In a one-to-one direct message with Claude Tag, Claude reaches repositories on a registered GitHub Enterprise Server host through the sender's own GitHub Enterprise account. The repositories granted in a bundle, which is how admins make repositories available in channels, are not the route. In your DM, your account needs push access to the repository, and your organization's GitHub App installation on the instance has to include it. Channels work the other way and use the bundle's grants.